**Install may use a custom registry or package source**

**Install may use a custom registry or package source** is the finding shown when the Claude plugin directory holds a plugin that runs a package install and also includes a package-manager configuration file setting a registry, index, proxy, or other package source. `.npmrc`, `bunfig.toml`, and `uv.toml` are examples. In a plugin that uses a package launcher, a command such as `npx` that downloads a package and runs it, the same file blocks the submission.